**Q: I'm a new PM and curious what product managers at Cooke actually hand over to Claude day to day. Any specifics?**

Anthropic's August 20, 2026 article on monday.com names three tasks. Product managers at Cooke, the family-owned seafood company, use Claude to convert approved charters and requirements into initial project plans. They also have Claude generate status reports. The third task is surfacing risks and issues, which feed straight into the RAID logs that Cooke keeps on monday.com. The plans start from charters and requirements that have already been approved, and what Claude produces is the initial plan. This work spans roughly 200 projects, a count that includes both active and proposed ones.